**The Claude Tag Admin permission**

**Claude Tag Admin** is a permission on the Enterprise plan through which an Owner of the Claude organization can delegate many of the controls that restrict where Claude Tag, Claude's Slack app, operates. It matters because most of those controls otherwise require the Owner role. The permission hands off many of the controls, not necessarily all of them.